"Honest confidence" is an implementation hint in the Intake & Assessment subskill of the Prior Authorization Review skill, part of Anthropic's anthropics/healthcare repository. It asks Claude to rate its confidence honestly while assessing a prior authorization request, and it says that low confidence should trigger warnings or human review. A related instruction tells Claude to flag borderline cases for human review. The skill produces draft recommendations only, and the payer organization remains responsible for final decisions.